Sofia maintains a university's enrolment service, recently rewritten in Python. Her test log ends with a line of pass counts, but she needs to show that the specific test behind one tuition rule ran. The log can't tell her that.

The code-modernization plugin's `modernize-verify` command for Claude Code keeps two kinds of evidence for this reason. Where the runner can write JUnit-style XML, Claude keeps it: Maven writes `target/surefire-reports`, and other runners use `pytest --junitxml=<file>`, `dotnet test --logger "junit;LogFilePath=<file>"` or `trx`, `jest-junit`, or `gotestsum --junitfile <file>`. Either way, Claude saves the raw output:

```
<test command> 2>&1 | tee analysis/$system/equivalence/<suite>.test-output.txt
```

Only the XML lists each test, so only the XML can show that a business rule's test ran. A raw log supplies counts. For Sofia's question, the `--junitxml` file is the one that matters.